A freight broker's back-office app has Claude read scanned shipping documents. The developer can either put each document directly in the request or upload it to Anthropic's file storage first, and she assumes the two routes are treated identically.

They differ. PDF support in the Claude Messages API (`/v1/messages`) is eligible for both zero data retention (ZDR, Legacy and Enterprise Frontier Safeguards) and HIPAA readiness, two kinds of data handling arrangement that Anthropic offers. The HIPAA eligibility has a condition: it applies to PDFs sent inline through the Messages API, and not to PDFs that go through the Files API.

The Files API (`/v1/files`) is eligible for neither arrangement, and it retains files until they are explicitly deleted or reach their configured expiration. Sending each shipping PDF inline is the route that keeps both eligibilities; uploading it first brings in Files API retention.